**What does "dignity-driven AI" mean?**

It is the name that Alistair Stephenson, Chief Strategy and Impact Officer at the National Domestic Workers Alliance (NDWA), gives to the approach behind Ask Aya, the organization's Claude-based support tool for domestic workers. In his words, "Dignity-driven AI is the type of AI that serves the people most affected by technology, and where those people aren't treated as an afterthought or a focus group." At NDWA, those people are nannies, house cleaners, and home care workers, who helped design and vet Ask Aya and chose its name and logo.